A travel-booking assistant built on Claude Fable 5.2 starts failing partway through conversations. Its developer has been pasting two consecutive Claude API request bodies into a text comparison tool and wading through differences that may not matter.

The relevant mechanism is preserved thinking: a replayed `thinking` block must match the `system` prompt, the set of `tools` and the messages that came before it. The script `prefix_diff.py`, shipped with the `/claude-api preserved-thinking-migration` workflow, is built for this comparison. It diffs consecutive request bodies in the parts that the check compares, and it names each difference in the API's own vocabulary.

To look for the responsible code, the developer adds `--scan`, which greps a repository for the usual culprits behind edits to earlier content. The script is dependency-free Python 3, lives under `shared/preserved-thinking-migration/`, and needs no credentials.